**`mcp_server_id` and `mcp_server_name` (Compliance API)**

`mcp_server_id` and `mcp_server_name` are optional, nullable string fields on two activity types returned by GET `/v1/compliance/activities`: `integration_user_connected` and `integration_user_disconnected`. They apply when the integration is a remote MCP (Model Context Protocol) server. `mcp_server_id` holds the ID of the server that the user connected to or disconnected from, and `mcp_server_name` holds that server's display name.